Status `429` from the Claude Tag API (beta, Claude Enterprise organizations only) calls for the same handling whatever caused it: read the `retry-after` header, wait that many seconds, and send the request again. The cause can be the organization's read or change budget reaching its limit. For a request that sets up a channel, the cause can also be Slack's own rate limits.